A hands-free cooking timer reads Claude's answers aloud. Its developer wants the speaker to voice only the answer while the screen shows a summary of the reasoning behind it.

Streaming thinking summaries on the Claude API delivers the two as different delta types, each with its own field. After a request with `thinking={"type": "adaptive", "display": "summarized"}`, every `content_block_delta` event has a delta, a small piece of new content. A `thinking_delta` holds summary text in `delta.thinking`. A `text_delta` holds answer text in `delta.text`. Branching on `delta.type` in Python sorts them:

```python
spoken = []
for event in stream:
    if event.type == "content_block_delta":
        delta = event.delta
        match delta.type:
            case "thinking_delta":
                print(delta.thinking, end="", flush=True)
            case "text_delta":
                spoken.append(delta.text)
```

Here `stream` comes from `client.messages.stream`. Only the contents of `spoken` go to the voice engine.